A company's chief financial officer asks its lawyer whether government clearances spotted during document review will make it onto the list of things to finish before closing. The lawyer uses Anthropic's claude-for-legal corporate-legal plugin, whose diligence-issue-extraction skill reads data-room documents and passes pre-closing actions to the closing-checklist skill. Regulatory filings and approvals are one of the kinds of action it passes along. The skill names HSR, CFIUS, foreign-investment review, and sector-specific approvals flagged during extraction. Its rule is that any finding implying a discrete pre-closing action becomes a checklist item, and that the handoff reaches beyond third-party consents. So a CFIUS or HSR point raised while reading documents is meant to reach the checklist alongside the counterparty consents.